**Where the messages live on Managed Agents turn spans**

*I switched to Full content so that spans include prompts and responses. Which OpenTelemetry attributes hold what the Claude agent received and said? I also can't see a system prompt on the turn I opened.*

Read the `anthropic.session.turn` span, which covers one agent turn in a Claude Managed Agents session:

- `gen_ai.input.messages` holds the input: your messages and tool results, `system.message` events, and messages from other threads.
- `gen_ai.output.messages` holds the output: the agent's messages, tool uses, and tool results.
- `gen_ai.system_instructions` holds the system prompt, on a thread's first turn span.

If you opened a later turn, go back to the first turn of that thread for the system prompt. Grouping by `gen_ai.conversation.id` and sorting by start time gets you there.